Detecting prompt injection, authorizing agent tool calls, redacting sensitive data, and blocking bots and abuse are four security jobs that one Claude marketplace plugin names together. Its listing puts them in a single sentence: "Detect prompt injection, authorize agent tool calls, redact sensitive data, and block bots and abuse." The product making that claim is Arcjet, which its listing calls a runtime security platform.